`.systemOfTextBlockParams(...)` is the `MessageCreateParams.Builder` method in the Claude Java SDK that takes the system message as a list of `TextBlockParam` objects. Each block can hold a `CacheControlEphemeral`, the marker that requests prompt caching. This form is the one to use for a cached system prompt, because the simpler `.system(String)` overload has no way to carry cache control.

```java
import com.anthropic.models.messages.TextBlockParam;
import com.anthropic.models.messages.CacheControlEphemeral;

.systemOfTextBlockParams(List.of(
    TextBlockParam.builder()
        .text(longSystemPrompt)
        .cacheControl(CacheControlEphemeral.builder().build())
        .build()))
```